**Withdrawal or inactivity: ending an Experimental or Beta MCP extension**

"Withdrawal or inactivity" is the route by which SEP-3392 (created 2026-09-25) ends a Model Context Protocol extension at the Experimental or Beta stage. An Extension Maintainer, a maintainer listed in the repository's `MAINTAINERS.md`, MAY withdraw such an extension, and it then moves to `specification/archived/`. Separately, the Core Maintainers MAY archive an Experimental or Beta extension that has had no merged change and no Working Group or Interest Group activity for six months.